Questions about deleting data sent to Claude are answered in different places depending on the product. People on Claude Free, Pro or Max, including those using Claude Code from accounts on those plans, belong under Anthropic's separate consumer guidance. Customers of commercial products, for example the Anthropic API or Claude for Work, are the audience for the Anthropic Privacy Center article titled "Can you delete data that I sent via API?"